An architect whose team knows JSON Schema draft-07 well has to explain why their new Model Context Protocol (MCP) server should use a later version. SEP-1613, created on 2025-10-06, gave four reasons for making JSON Schema 2020-12 the default for schemas embedded in MCP messages.

One was ecosystem alignment: the MCP Python SDK, through Pydantic, and the MCP Go SDK preferred or used 2020-12. Another was capability, since 2020-12 offers better validation and better support for composing schemas. Community preference counted too, with multiple maintainers and community members advocating 2020-12 over draft-07 in the discussion of PR #655. Finally, 2020-12 was the stable version as of 2025. She can present these points as the reasoning behind the decision, noting that the SEP is a historical record and the current MCP specification defines present requirements.